**Troubleshooting: a self-hosted scheduled deployment isn't producing results**

These entries cover scheduled deployments, which start agent sessions at set times, on a self-hosted Claude Managed Agents server.

**It saved without complaint, but every run is refused.**
Check which credential created it. Runs of a scheduled deployment made with a person's sign-in act as that person and get only the `user` role's default access, even when the person is an administrator. If the runs depend on a subagent, skill, or memory store that belongs to someone else, the server stores the scheduled deployment and then refuses each run.

**The schedule paused itself.**
Something that it uses, a vault for example, was archived or is missing. The server responds by refusing the run and pausing the schedule. List the runs that have errors with the server API key, and work from each error.

**All schedules went quiet and no alert arrived.**
Find out whether your own authorization service has replaced the built-in roles. In that setup scheduled deployments are unavailable, and existing ones stop silently. Move the job to a scheduler such as cron that starts each session.

**The run shows success, but there's no output.**
Success means only that the session started. A model call may have failed later, so read the session history.

**The run started and then stalled.**
It may be waiting for a person, and a wait for approval can occupy a worker for an hour. Give the agent tools that need no approval, and tell it in the run's first message that nobody is available to answer questions.